**I'm writing a wrapper that supports several Claude models. Is there one universal "off" setting for thinking I can hardcode?**

No single value works everywhere. The Messages API has two `thinking.type` values that turn off thinking, `"disabled"` and `"between_tools"`, and a model accepts one of them or neither. Claude Haiku 5.5 takes `"disabled"`, Claude Sonnet 5.5 takes `"between_tools"` (both at `high` effort or lower), and Claude Sonnet 5.6 takes neither because it always thinks. Your wrapper needs to choose per model.

With either value, the `thinking` object takes no other field. In the Python SDK, send just the type:

```python
thinking={"type": "disabled"}       # Claude Haiku 5.5
thinking={"type": "between_tools"}  # Claude Sonnet 5.5
```